A regulatory writer at a small device company is drafting a study protocol with Claude Code and wants to know how much text to expect on tracking and reporting harms to participants. The clinical trial protocol skill in Anthropic's life-sciences GitHub repository answers this in its Step 4 reference file, `04-protocol-operations.md`, which gives Claude a line target for each adverse event subsection it generates. Time Period and Frequency for Event Assessment and Follow-Up (8.3.4) gets 50 lines, and Adverse Event Reporting (8.3.5) also gets 50. Serious Adverse Event Reporting (8.3.6) is the longest of this group at 80 lines. Reporting Events to Participants (8.3.7) and Events of Special Interest (8.3.8) get 30 lines each, and Reporting of Pregnancy (8.3.9) gets 40. The writer can install the skill with:

```bash
/plugin marketplace add anthropics/life-sciences
/plugin install clinical-trial-protocol@life-sciences
```